Working out which hosts a thread can reach in a multiagent Claude Managed Agents session takes two operations. Keep only the hosts common to every allow-list on its path, and pool every block-list on it. If the coordinator allows `docs.example.com` and `arxiv.org` while the roster agent it calls allows only `arxiv.org`, that thread reaches `arxiv.org` alone. The lists counted are the roster agent's own, each caller's and the coordinator's current ones, so tightening is possible and loosening is not. The fields involved are `allowed_domains` and `blocked_domains`.